The iOS common-issues guide is a troubleshooting file in the Video SDK skill of the Zoom plugin, which lives at `partner-built/zoom-plugin` in Anthropic's knowledge-work-plugins GitHub repository. Its path inside the plugin is `skills/video-sdk/ios/troubleshooting/common-issues.md`. Four problem areas make up the guide: a join that fails with a token or auth error, media controls that appear stuck, a participant list or video tiles that desync, and build or runtime binary issues. Each area comes with two short checks for a developer working on a Zoom Video SDK iOS app.